**Q: After ticket-deflector declines a refund, what ends up in HubSpot, and what does the owner hear back?**

In the refund-denial example for the ticket-deflector skill in Anthropic's Small Business plugin, a note is logged on the customer's HubSpot contact, labelled "Ticket Deflector" with the date. It records the transaction and amount, the decline and its reason, the alternative offered, what is awaited from the customer, and any owner commitment. The sample note opens: "Ticket Deflector — 2026-07-27: Refund requested on PP-5512-XXXX (USD 329, 14 months old). Declined — outside 60-day window." It then covers the warranty claim, the awaited video and the owner's promise to cover repairs if the claim is denied. The owner gets a one-line report: reply sent, refund declined and why, alternative offered, note logged.